**The role of `&&` in capture-then-send**

Capture-then-send is how the `ant` CLI takes a script's output as a Claude API request body: store the output in a variable, then pass it as a here-string (bash and zsh). The `&&` between the two steps keeps `ant` from running when the script fails.

```sh
body=$(python3 gen.py) && ant ... <<<"$body"
```

One exception applies. A here-string can put the body in a temp file, so when a required field holds a secret, send it with `printf '%s' "$body" | ant ...`.